`cache_control: {"type": "ephemeral"}` only adds cost on a Claude API prompt that has no reusable prefix. Prompt caching matches from the start of the prompt, so if the first 1K tokens differ on every request, no later request can read what an earlier one stored. Each call pays the cache-write premium and gets zero reads in return. For prompts that change from the beginning every time, the marker should be left off.